**Timeline: what happens between data fetching and rule discussion in tres-erp-rule-suggestions**

The tres-erp-rule-suggestions skill in the TRES Finance plugin guides Claude through creating ERP accounting rules for crypto organizations. After Step 1 writes the organization's data to `data/<org_name>/`, four steps follow in this order.

**Step 1.5, presync report.** This step is optional but recommended. Claude offers to export a report showing how the current rules map transactions to accounts and where gaps lie, either for a start/end date range or for all-time. The analysis has four parts. Errors reading `no_account_matched` are direct input for rule gaps. The distribution of the `COA Mapping Rule` column shows which rules are active and how much falls to the default. Debit/credit per account validates accounting sense, and clearing account net balances flag imbalanced clearing flows.

**Step 2, inventory strategy.** Claude reads the cost basis mode from `org_info.txt`. The skill ranks this as the single most important decision, since the whole inventory rule architecture depends on it. Claude stops here until the user confirms the strategy.

**Step 2.5, account gap analysis.** The chart of accounts is compared with the rule engine's needs, and missing accounts are flagged before rules are designed. Rule design waits until every needed account exists.

**Step 3, internal analysis.** Claude reads all files in `data/<org_name>/` and builds its understanding internally, without dumping a wall of text on the user. Its checklist covers verified asset classes with exact names that are never invented or guessed, tags grouped by purpose, available accounts by type with UUIDs, existing rules, wallets grouped by purpose, and which wallet holds which verified assets.